A fitness coaching startup is choosing where to access Claude. Its design has two parts: the agent's tools run in the startup's own containers, and the agent recalls each member's training goals from one session to the next. The team is weighing the AWS and Google Cloud offerings.

In Claude Managed Agents terms, the first part is a self-hosted environment (`config.type: "self_hosted"`), and the second is a memory store, a set of memory files held by Anthropic and attached to a session. The combination has a platform limit. Memory stores for self-hosted sessions are not available on Claude Platform on AWS or on Claude Models on Google Cloud (Anthropic managed).

The design as drawn therefore cannot use attached stores on either of those two platforms. Where the feature is available, it also requires a Python, TypeScript or Go SDK worker, which downloads each store and syncs changes back.